On-call work has taught Darius, a site reliability engineer, to worry about shell commands that cannot be undone. He wants each one assessed before it runs against live systems, and he cannot list every dangerous pattern in a script.

Anthropic's plugin-structure skill, in the plugin-dev plugin of the claude-plugins-official repository, includes an advanced Claude Code plugin example that covers this with a prompt-type hook, one whose content is written instructions instead of a script. It sits under `PreToolUse` with the `Bash` matcher and `"timeout": 20`. The prompt asks whether the command is safe for a production environment, names destructive operations, missing safeguards and potential security issues as things to check, and says commands should be idempotent and reversible.

```json
{
  "matcher": "Bash",
  "hooks": [
    {
      "type": "prompt",
      "prompt": "Evaluate if this bash command is safe for production environment. Check for destructive operations, missing safeguards, and potential security issues. Commands should be idempotent and reversible.",
      "timeout": 20
    }
  ]
}
```